"Reply with the total and nothing else" is the kind of instruction that can backfire in one specific setup on Claude Platform. When only a number is requested and effort is `low` or `medium`, steps sometimes get skipped and the figure comes out wrong. The problem is occasional, and the remedy is to have the model work the calculation out. This caution applies to Claude Opus 5.6 with adaptive thinking.